Several companies that one analyst covers report results in the same week, and she is tempted to push one write-up to the following week so she can polish it. The best-practices guide for the earnings-analysis skill, in the earnings-reviewer plugin of Anthropic's anthropics/financial-services repository, argues against that delay. Its first tip is "Speed matters": an earnings update should be published 24-48 hours after earnings, not days later.

The same guide lists being too slow among the common mistakes, because publishing 5 or more days after earnings loses relevance. Its timeliness checklist adds that a report published later than 48 hours after the earnings release should be acknowledged as a "delayed reaction". For her schedule, that means counting the 24-48 hour window from each company's earnings release and labeling any note that misses it.